Prompt caching in the Claude API matches on a prefix, so rewriting the top-level `system` parameter late in a conversation invalidates everything cached after the change. A developer with a fresh operator instruction, say a mode switch or some injected state, can avoid that loss and still speak with operator authority. The technique is to leave `system` alone and append an entry to `messages`, such as `{"role": "system", "content": "Terse mode enabled - keep responses under 40 words."}`. This is the mid-conversation system message, available only on supporting models.